A plugin can be installed for every member of a Claude Team or Enterprise organization while the connector it includes is still missing. Choosing **Required** or **Installed by default** as the plugin's availability does nothing to add bundled connectors. Two more actions are needed: an Owner adds the connector for the organization, and afterward members connect it with their own account. The Owner's step happens in **Organization settings > Connectors**.